**Worked example: rolling out Claude for Excel and Outlook on Amazon Bedrock**

A company runs Claude on Amazon Bedrock and wants Claude for Excel and Claude for Outlook for its staff. The IT admin considers Bedrock direct, the connection path on which the add-in authenticates via Microsoft Entra ID and calls Bedrock without intermediaries.

The admin begins with what every third-party path demands. The company has Microsoft 365 with Entra ID for admin consent and token issuance, and it installs the add-ins via admin deployment; Microsoft AppSource would also have served.

Next come the AWS requirements. The account needs Claude model access enabled in the target region, and the admin sets up an IAM OIDC identity provider and a role that trust Microsoft Entra ID tokens.

Outlook adds two checks. An admin must grant Microsoft Graph consent for four permissions, through Anthropic's app or the company's own Entra app registration:

```
Mail.ReadWrite
Calendars.Read
User.Read
offline_access
```

The path must also offer Claude Opus 4.7 or later, or Claude Sonnet 5 or later, so the admin confirms that one of those models is available on it.

Suppose instead that the company's Bedrock region were in AWS GovCloud (US). Bedrock direct would be ruled out, because it does not support those regions. The company could turn to an LLM gateway that it operates itself, knowing that Anthropic has not tested a gateway with Amazon Bedrock in GovCloud.

In either case the company's IT team owns these resources. Anthropic cannot provide the credentials or reset them.